**Is there a Claude plugin that takes a list of names and gives me printable certificates?**

Yes. Certificate Maker, a plugin listed in the Claude marketplace at claude.com/marketplace/plugins/certificate-maker, does that job. You start from a list of names, and the plugin turns it into certificates to print. The output is one finished page for each person on the list, and all of the pages share the same design. Each certificate carries the reason it is being given, the date and lines to sign on. A list of twelve names would therefore come back as twelve matching pages. The listing has an "Add to Claude" link.